Pinpoint citations, meaning subsection letters, clause numbers within SCCs, paragraph numbers and volume/page references, carry the highest fabrication risk, so they are tagged `[verify-pinpoint]` and always checked against a primary source. Effective dates, thresholds, UK Addendum / IDTA status, SCC modules and versions, adequacy decisions, case holdings, regulator guidance and implementing regulations get `[verify]`. Stable references like SCC Decision 2021/914, GDPR Art. 28 or the Art. 33 72-hour breach notice are `[settled]`: lower priority, though verified before filing. This three-tier scheme for model-knowledge citations belongs to dpa-review, a privacy-legal skill in Anthropic's claude-for-legal GitHub repository.